**How async tools change the meaning of "idle" in Claude Managed Agents**

A Claude Managed Agents session has async tools only when it was created with `async_tools={"type": "enabled"}`. With the setting on, the agent keeps working and can answer messages while its tool calls run. To do this, the agent writes scripts that call its tools, and Anthropic's servers execute those scripts. The client never sees a script, because no event shows one. What it does see are the usual events for every call that runs.

Without async tools, the agent does nothing else until its calls have results. With them, the session remains `running` for as long as anything else can continue. Suppose one call is waiting for the client's answer while other work proceeds. The session has no reason to go idle, so a `session.status_idle` event might never arrive for that call. The same holds for the `session.status_idled` webhook. The signal to act is therefore the tool-use event itself, and the client answers each call when that event arrives.

Webhook-driven clients feel this most. A client that relies on webhooks has to add a second channel: it either keeps an event stream open or also lists the events of sessions that are `running`.

Idle events still matter for deciding when to leave the stream. The idle-break gate, which is the rule for when a read loop exits, is unchanged by async tools. At an idle with `requires_action`, the client goes on reading. At any other idle, it stops.